**Parents of `anthropic.model_request`**

An `anthropic.model_request` span, which the Claude API emits for one run of a model, is placed under the OpenTelemetry span of whichever step makes the model request. There are four possibilities: the API request's span, such as `anthropic.messages.create`; an `anthropic.session.turn` span in Managed Agents; an `anthropic.compaction` span; or a tool span. The tool span case applies on the Messages API, when the tool itself calls a model, as the advisor tool does.